**Q: Can the schema for image extraction with LlamaIndex and Claude hold a list of rows, or does it have to be one flat object?**

Nested works. The Claude Cookbook "Multi-modal" notebook, published March 8, 2024, describes its output with two Pydantic `BaseModel` classes in Python, one contained in the other:

```python
from pydantic import BaseModel

class TickerInfo(BaseModel):
    """List of ticker info."""
    direction: str
    ticker: str
    company: str
    shares_traded: int
    percent_of_total_etf: float

class TickerList(BaseModel):
    """List of stock tickers."""
    fund: str
    tickers: list[TickerInfo]
```

`TickerInfo` represents one trade with five typed fields, while `TickerList` holds a fund name plus a list of those trades. The outer class is given as `output_cls` to `MultiModalLLMCompletionProgram`, LlamaIndex's program for structured output from images, running on `AnthropicMultiModal`. The notebook's run returned fund `ARKK` with a single `TSLA` entry.